**Q: My Mantle model isn't in the list when I type `/model` in Claude Code. How do I get it there?**

Add its ID to `availableModels` in your Claude Code settings file. Each entry that starts with `anthropic.` becomes a custom option in the picker, and those matching the format used by Mantle (the Amazon Bedrock endpoint for the native Anthropic API shape) are routed there.

```json
{
  "availableModels": ["opus", "sonnet", "claude-haiku-4-5", "anthropic.claude-haiku-4-5"]
}
```

The same setting also restricts the picker to what you list, so include every model you still want to select, not just the Mantle one. Swap `anthropic.claude-haiku-4-5` for an ID your account has been granted.